When a drug is described only as a "cancer immunotherapy" and its phase is not clear, three answers are sought: the planned phase (1/2/3), whether the trial is first-in-human or backed by prior safety data, and the cancer type and line of therapy being targeted. When it is unclear what the intervention will be compared against, two are sought: placebo, standard of care or active control, and any existing treatments worth considering as comparators. Both sets appear as example questions for Claude in the Clinical Trial Initialization Skill of Anthropic's anthropics/healthcare repository.